How long can an application keep calling a given Claude model? The answer comes from the model's retirement commitment. For `claude-sonnet-5-5`, the Claude API ID of Claude Sonnet 5.5, the commitment reads "Not sooner than September 28, 2027". Commitments of this kind are collected for all Claude models in one Claude Platform reference, Model deprecations, which a developer can open at https://platform.claude.com/docs/en/about-claude/model-deprecations when scheduling work around a model's remaining lifetime.